**Why would prompt caching pay off less on a quick agent job that finishes in a few calls?**

Cached content saves money each time a later request reads it, and a short session offers few of those reads. Anthropic's Claude Managed Agents task set shows the effect. For Claude Haiku 5.5's run on October 7, 2026, the caching factor (token cost with all input at the uncached input price, divided by token cost with caching) was a low 1.7.

The sessions had a median of 4 requests. Most input tokens arrived as tool results on the second or third request, so they were read from the cache only once or twice before the session ended. A second run, on October 8, also gave 1.7.